**Worked example: reading one day of skill usage with the Claude API**

An analyst wants to know how much each skill was used in her organization on a particular day. She works out which Claude API call fits the question by checking it against three needs.

Her first need is a breakdown by skill. The beta organization analytics operation called Get Skill Usage returns per-skill usage, so each skill's usage is reported on its own.

Next comes the date. Her question concerns one day, and a given day is the period that Get Skill Usage covers.

The third need is to collect the whole result. Get Skill Usage pages its output with cursors. A cursor is a marker of where one page of results stopped, so the analyst's script has to follow that pagination until it holds the full day's data and cannot assume that the first response is complete.

With those points settled, she sends a GET request to the skills path under organization analytics:

```
GET /v1/organizations/analytics/skills
```

She also records in her project notes that this endpoint belongs to the beta part of the Claude API.